**Q: Could someone show a full Python example of storing a user's Slack MCP OAuth tokens for Claude Managed Agents, refresh included?**

In Claude Managed Agents (beta), you add an `mcp_oauth` credential to the user's vault. Here `vault` is that user's credential collection, returned earlier by `client.beta.vaults.create`. With the Python SDK:

```python
credential = client.beta.vaults.credentials.create(
    vault_id=vault.id,
    display_name="Alice's Slack",
    auth={
        "type": "mcp_oauth",
        "mcp_server_url": "https://mcp.slack.com/mcp",
        "access_token": "xoxp-...",
        "expires_at": "2099-12-31T23:59:59Z",
        "refresh": {
            "token_endpoint": "https://slack.com/api/oauth.v2.user.access",
            "client_id": "1234567890.0987654321",
            "scope": "channels:read chat:write",
            "refresh_token": "xoxe-1-...",
            "token_endpoint_auth": {
                "type": "client_secret_post",
                "client_secret": "abc123...",
            },
        },
    },
)
```

The server URL, `access_token` and `expires_at` sit at the top level of `auth`. The nested `refresh` block lets Anthropic refresh the access token when it expires, and `client_secret_post` sends the client secret in the POST body of that refresh call.